Developer API keys and workspace IDs route Claude Platform requests: whichever one is sent with a request determines the workspace that the request uses. This matters for Enterprise Frontier Safeguards (EFS), the beta Zero Data Retention offering, because EFS takes effect for a whole workspace. A request meant for EFS therefore carries the key or the ID of a workspace where EFS has taken effect. Protected health information (PHI) must not be sent to such a workspace, since EFS is not a HIPAA-eligible service.